Halfway through a refactor, Devon notices odd behavior in Claude Code and suspects one of the several add-ons he installed. He was about to delete plugin folders by hand to find the culprit.

Those add-ons are mods, plugins whose handlers run inside Claude Code, and there are supported ways to stop them. To stop all the mods he installed for a single session, Devon starts Claude Code with the `--safe-mode` flag. That flag disables his other customizations as well, so a clean session doesn't prove that a mod in particular was responsible. To stop just one mod, he runs `/plugin`, opens the **Installed** tab, and disables or uninstalls that mod's plugin. Undoing the same change turns the mod back on, which lets him test the suspects one at a time.